`morning-plant-pulse`, a skill in the Claude for Manufacturing plugin, starts by finding the plant setup. Claude runs this command from the task's own folder and never changes directory into the plugin:

```
python3 -I <this skill's folder>/../../shared/scripts/plant_setup.py find
```

Claude then does the `setup_page_first` step that the script gives, reads the profile at `profile_path`, and reads any rate at `rates_path`.